**More history means Claude knows more, surely. Why would anyone deliberately delete parts of the conversation?**

Extra history stops paying off at some point. Context is a finite resource with diminishing returns, and irrelevant content degrades the model's focus, so a transcript crammed with stale material can work against you.

Context editing, a beta feature of the Claude API (header `context-management-2025-06-27`), addresses this by selectively clearing specific content as the conversation history grows. You get fine-grained runtime control over what Claude receives, which turns the prompt into something you actively curate. Optimizing costs and staying within limits are benefits too, but the curation of what the model sees is a purpose in its own right.